**Q: Just curious while drawing up our architecture notes: when my app calls Claude through Microsoft Foundry, what does Microsoft tell Anthropic about my Azure account, and is it a one-time thing at setup?**

It happens on every call. For each Claude request made through Microsoft Foundry, Microsoft passes Anthropic identifiers for your Azure account. Those identifiers include:

- The tenant
- The subscription
- The Foundry resource that the call went to

This holds under both hosting options, Hosted on Azure and Hosted on Anthropic. The subscription is also the level at which Anthropic configures what it retains from these calls, so if your notes need a subscription's retention settings, ask your Anthropic account team or your Microsoft seller.